**Q: What's the format of the cost log that the Claude Code Migration Kit's feasibility step writes?**

The feasibility prompt (`prompts/00-feasibility.md`) in Anthropic's Claude Code Migration Kit appends one timestamped line to `migration/cost-log.tsv`. If the file is absent, it is created with this header, where `\t` stands for a tab:

```
step\ttimestamp\twall_clock_min\ttokens\tsubagents\tmodel
```

Rows are plain tab-separated values with no `key=` prefixes. Real values go in where available, and `unknown` goes in where they are not. The prompt's example of a valid row is:

```
3	2026-06-11T14:02Z	21	2035336	35	claude-sonnet-4-6
```

The step number and values will differ from run to run, but the format stays the same.